**GitLab productivity gain from Claude: what number?**

A range rather than a single figure: 25–50%. Anthropic's case study on GitLab's use of Claude Enterprise reports productivity gains of 25–50% across teams, observed during GitLab's initial pilot program with Claude for Work, when the company incorporated Claude into key workflows. Taylor McCaslin, GitLab's product lead for AI and ML tech, described the effect in qualitative terms as well: "Everyone who uses Claude emphasizes that it enhances productivity. That is consistent across the board."